The portfolio-rebalance-review skill in Anthropic's Claude for Financial Advisors plugin has a set list of follow-ups to offer at its close, when the run can deliver them. Three are further reads on the portfolio built in Step 2b, the analytics step: thematic and factor exposure, concentration and flagged issues, and a wealth projection. Another is an alternative approach drafted beside the existing plan, either contributions only or a rebalance to the band edge rather than to target. The last is a comparison of current against proposed in Advisor Center. When the advisor's ask was meeting-shaped, /pre-meeting, the client review prep skill, is offered among them too.